**When I set up an agent with `/claude-api managed-agents-onboard` in Claude Code, what permission behavior do its tools get if I don't specify anything? And can I skip it?**

From Claude Code 2.1.318, the default is the `auto` permission policy, labeled "Judge risky actions". The command applies it to a new agent's built-in tools and to a quickstart template's MCP tools. This default matches the Claude Console. You can opt out by saying "run without asking". If you say nothing about permissions, `/claude-api managed-agents-onboard` gives both sets of tools the `auto` policy.